If the first call fails, a developer at an aquarium wants to be sure the fault lies in the connection and not in her own feeding-schedule code. She needs the smallest possible server to put behind it.

The quickstart for MCP tunnels on Claude Platform (research preview) supplies one in Python, saved as `hello_server.py`:

```python
from mcp.server import MCPServer

mcp = MCPServer("hello-server")


@mcp.tool()
def hello(name: str = "world") -> str:
    """Say hello to someone."""
    return f"Hello, {name}!"


if __name__ == "__main__":
    mcp.run(transport="streamable-http", host="0.0.0.0", port=9000, stateless_http=True)
```

The server is an `MCPServer` named `hello-server`, imported from `mcp.server`. Its only tool, `hello`, is registered by the `@mcp.tool()` decorator and takes an optional `name` that defaults to `"world"`. It uses the `streamable-http` transport, binds to `0.0.0.0` on port 9000, and sets `stateless_http=True`. The quickstart's proxy route points at that same port.